**Refusing a user who has no membership or seat**

An assertion can pass every validation check and still describe someone who doesn't belong to the customer's workspace or lacks a seat there. Administrators testing the connection read the reason from `error_description`, so the connector's authorization server states the cause in that field. Whether Claude or the customer's identity provider issued the assertion makes no difference. In Enterprise Managed Auth for Claude connectors (Team and Enterprise plans), the error code for this refusal is `access_denied`, following section 4.4.3 of the Identity Assertion JWT Authorization Grant (ID-JAG).